**My thread accepted the compaction summary, then the next call returned 404. Why?**

*I'm using message threads on the Claude API with threshold compaction. The create request carrying my summary got a normal reply, but continuing from it fails.*

Check where you placed the `compaction` block, the block that holds the API's summary. Threshold compaction (the beta `compact_20260112` edit) has two placement rules on a thread. The block belongs in an `assistant` message, and no other message may come before that one. Also, the request can't end on an `assistant` message that holds anything other than the block. Break either rule and the API might answer without storing the request, which leaves nothing to continue from and produces the 404. A valid `messages` value looks like this:

```json
[
  {
    "role": "assistant",
    "content": [{ "type": "compaction", "content": "[summary text]" }]
  }
]
```